# Troubleshooting: Get Connector returns 404 or 400

**Applies to:** `GET /v1/organizations/connectors/{connector_id}` in the Claude API's beta Connectors API, which retrieves a remote MCP server (a Connector) that an organization has added.

**Before anything else,** confirm eligibility. Only Claude Enterprise organizations have the Connectors API. Claude Platform (Claude Console) organizations do not, and neither do organizations with HIPAA readiness enabled.

## 404 responses

Several different situations produce this status:

1. **The beta header is missing.** Without `anthropic-beta: ce-connectors-2026-09-16`, the API responds as though the endpoint did not exist. Add the header to every request.
2. **The connector was removed.** Once the organization has removed a connector, requesting its ID yields `404`.
3. **The key cannot read another organization.** Pointing the `organization_id` query parameter at a child organization works only for a `read:compliance_org_data` or `read:org_audit` key created for all of a parent organization's linked organizations. Every other key is limited to its own organization's ID.
4. **The target is not a child of the key's parent.** Even a key created for all linked organizations gets `404` for an organization outside that parent's children.
5. **The target lacks the Connectors API.** A child organization where the API is not available also produces `404`.

## 400 responses

A malformed `organization_id` causes a 400. The parameter accepts two forms, the organization's UUID or its `org_`-prefixed ID, and rejects anything else.

## An omitted `organization_id`

The parameter is optional in general, with one exception: a key that has no organization of its own has to send it on every call.